**Compose-style prompts in Nano Banana 2**

Compose-style prompts, such as one opening "Compose a vertical 9:16 UGC selfie frame using two reference images...", make Nano Banana 2 (Gemini 2.5 Flash Image) render a fresh AI-looking image inspired by `@Image1`, the first reference, according to the QuickDesign skill in anthropics/claude-plugins-community. The original's lighting, grain and lo-fi authenticity are lost. For UGC (user-generated content) work the skill defaults to edit-style prompts: `Edit @Image1: add ...` or `Take @Image1 as-is and only change ...`. It also says not to re-list scene details already in the reference, and to strip "photo-realistic", "studio quality" and "8K", which trigger regeneration.